An escape-room company wants an agent to write gentle hints for stuck players. The developer plans to load the full solution file into the agent's workspace, lock down the network, and trust that the final lock codes cannot get out.

That plan conflicts with how Claude Managed Agents (beta) works. Its security settings, such as limited networking and a small tool set, lower risk but do not remove it. An agent can still place data it is allowed to read into its own reply or into tool output, so a code could surface in the hint itself regardless of which hosts are blocked. The rule is to keep out of the sandbox any data that must never leave it. The developer should load only material that players may see and leave the final codes elsewhere.